**`save_to_disk` on Claude in Chrome screenshots**

`save_to_disk` is an option on screenshot actions in Claude in Chrome. Claude Code 2.1.211, released July 15, 2026, made it write the screenshot image to disk and return the path of the file. In earlier versions the option did nothing. Release 2.1.211 also hardened the validation that Claude in Chrome applied to paths used for file uploads.